**Slash before the star or not? `subject_prefix` for Idira SWA IDs ending in a container name.**

Keep the slash. In a Workload Identity Federation rule for the Claude API, when the SPIFFE ID from Idira Secure Workload Access ends with a pod or container name, replace only that last part with `*`:

```
spiffe://prod.example.com/k8s-nodegroup/ns/my-namespace/sa/my-service-account/*
```

A `subject_prefix` that ends in `*` gives access to every workload whose SPIFFE ID starts with the text before it. With the `/` in place, the prefix covers IDs under `my-service-account/`. Without it, the rule also matches `my-service-account-2`, and that workload gets access too.

Use the wildcard only when part of the ID changes. Otherwise, match the full SPIFFE ID.